**related-skills-surfacer: closing decision tree**

The related-skills-surfacer skill in the legal-builder-hub plugin (Anthropic's claude-for-legal repository) tells Claude to end with the next-steps decision tree defined under `## Outputs` in CLAUDE.md. The tree is a set of options for what to do next, and Claude is to customize them to what the skill just produced. Its five default branches are draft the X, escalate, get more facts, watch and wait, and something else. They are described as "a starting point, not a lock-in", and the lawyer picks among the options.